**I remember that a typo in `CLAUDE_CODE_GIT_BASH_PATH` made Claude Code quit on launch. Is it still that strict?**

That was the behavior before Claude Code v2.1.219. In those older versions, a nonexistent path in this Windows-only variable, which tells Claude Code where the Git Bash executable is, caused an exit at startup. They were also loose in the other direction: if a file did exist at the path, Claude Code used it as the shell without verifying that it was bash or sh.

From v2.1.219 on, neither happens. A missing path, or a file not named `bash.exe`, `sh.exe`, `bash` or `sh`, makes Claude Code ignore the variable, auto-detect Git Bash, and log a warning you can view with `--debug`.